Jason Dehler is the Healthcare practice lead at Blank Metal, the AI-native engineering firm that partnered with Wondr Health to build Wonda, an AI coach for a weight management program that runs on Claude through Amazon Bedrock. Describing what a healthcare project like this one demands of a model, Dehler said: "You need a model you can trust to stay in bounds, respond with clinical accuracy, and escalate appropriately if something goes wrong."